Every Monday morning, a growth analyst named Thandiwe reruns the same signup queries in BigQuery, builds a chart and posts it for the campaign team. When she is on leave, nobody sees the numbers.

Claude Tag can post that report in Slack on a schedule, provided the channel has a data warehouse connection. That connection links the channel to a warehouse such as BigQuery or Snowflake, and it runs the queries behind a marketing metrics digest. One message sets up the recurring post:

```text
@Claude every Monday at 9am Eastern, post last week's campaign metrics as a chart: signups by campaign, week-over-week change, and a two-line note on anything unusual.
```

Thandiwe names the timezone because schedules run in UTC. Before scheduling, she checks the channel with `@Claude what can you access from this channel?`. If no warehouse connection is there, an admin can add one.